**Fields of the `authorization_code` token request**

`grant_type: "authorization_code"` marks the request that exchanges a Sign in with Claude (beta) code for an ID token. The back end sends it, so the ID token never passes through the browser. In this Python example, `stored` holds the PKCE verifier saved at the start, and `client_assertion()` returns a JWT from your identity provider:

```python
import httpx

response = httpx.post(
    "https://auth.claude.com/v1/oauth/token",
    json={
        "grant_type": "authorization_code",
        "code": code,
        "code_verifier": stored["code_verifier"],
        "redirect_uri": REDIRECT_URI,
        "client_id": CLIENT_ID,
        "client_assertion_type": "urn:ietf:params:oauth:client-assertion-type:jwt-bearer",
        "client_assertion": client_assertion(),
    },
)
```

If an authentication library handles your sign-in, replacing its token request with this one might make it skip security checks.